**Progressive disclosure and cost per task**

Progressive disclosure means giving Claude only essential context up front and keeping the rest within reach, for example behind a lookup tool or the tool search tool. It shrinks the prompt prefix on the Claude API, but a smaller prefix does not always lower the cost per task. Claude may spend more tokens finding the deferred context than it would have spent reading that context at the start. The outcome depends on the shape of the agent's trajectory, meaning the turns and tool calls it takes, so validate prefix savings against your own eval.